**Dos and don'ts for credentials on a Docker Compose install**

These rules are for self-hosted Claude Managed Agents running on the Compose stack. They cover two parts: the `secret_store` section, which sends new vault credentials' secrets to your secret manager under a reserved name prefix, and `cma-egress`, the egress gateway proxy.

**Do** turn the gateway on before you create an environment variable credential. It starts out off, and the server accepts this credential type only while it is on. The sandbox gets a placeholder, and the gateway supplies the real value in requests to the hosts that the credential lists.

**Do** load it from the `.env` file beside `docker-compose.yml`, then run `docker compose up --build -d`:

```
CMA_EGRESS__ALLOWED_HOSTNAMES=api.github.com
COMPOSE_FILE=docker-compose.yml:docker-compose.egress.yml
```

Put commas between hosts, and add any other Compose file you use to the `COMPOSE_FILE` line.

**Don't** leave `COMPOSE_FILE` set in your shell, where it takes precedence over `.env`. Unset it.

**Don't** write an `egress` section in `compose.config.yaml`. The server's other `egress` settings come from `docker-compose.egress.yml`.

**Do** pick `secret_store` values that can last. Editing `type`, `prefix`, `region`, `project`, `vault_url`, or the optional HashiCorp Vault settings `mount` and `namespace`, cuts the server off from secrets it wrote earlier.

**Don't** remove `secret_store` or point `address` at another Vault and expect existing credentials to follow. The server finds those secrets again only when the old values are restored.

**Don't** put two groups on one stack if they must not reach each other's credentials, because a single identity reads everything under the prefix. Run one deployment per group, each with a separate identity and a separate prefix or key vault.